Prompt caching on the Claude API changes what you pay for the tokens in a cached prompt prefix. It does not change whether those tokens count toward the context window, which is all the text the model can reference when generating a response. A cached prefix still occupies the window, so include it when you work out how close a request is to the model's limit.